**We have three teams sharing one Claude Console organization and everything is mixed together. Is there a way to split things up without making new accounts?**

Yes, that is the job of Workspaces. A Workspace in the Claude Console is a collaborative space inside your Console organization, and teams use Workspaces to keep their API resources separated by use case. You could give each of your three teams its own Workspace, or create one per project, while everyone stays in the same organization. Keep the cap in mind when you plan the layout: a single organization can have at most 100 Workspaces.